Wen is writing a small internal wrapper function that removes a group from her employer's Claude Enterprise organization, and she needs to decide which arguments the function should take.

The Claude API's Delete RBAC Group endpoint keeps the signature short. It has a single path parameter, `rbac_group_id`, a string holding the ID of the RBAC Group to remove. The value goes directly into the URL:

```
DELETE /v1/organizations/rbac_groups/rbac_group_012rppKaSVsmTo6NqRDXQXNF
```

The endpoint also accepts an `anthropic-version` header, a string that is optional; `2026-10-21` is an example value. Wen makes the group ID a required argument and the version an optional one. In the function's comment she records two limits: the RBAC Groups API serves Claude Enterprise organizations only, and groups with source type `"scim"` cannot be deleted by API while a directory is connected.